**What goes in `model` for a Bedrock agent in Terraform, and how do I control where it runs?**

One value settles both. The `model` argument of `anthropic_beta_bedrock_agent`, the Anthropic Terraform provider's resource for a Claude Managed Agents agent on Amazon Bedrock, takes a Bedrock inference profile ID, given as `id` inside an object:

```terraform
model = { id = "us.anthropic.claude-sonnet-5-5" }
```

The first part of that ID is a geography prefix, and it decides where the model runs. Examples of prefixes are `us.`, `eu.` and `global.`. In the snippet above, `us.` is the prefix. The prefix is not optional: Amazon Bedrock rejects an ID that lacks one with a 400 error.